Priya writes small AI tools on weekends and has an idea for a trivia helper she wants her friends to try. What holds her back is the thought of running servers and paying more each time the audience grows.

Anthropic addressed that problem in an article dated July 25, 2025, titled "Build and share AI-powered apps with Claude." It introduced the ability to build, host, and share interactive AI-powered apps directly in the Claude app. The stated aim was to let developers iterate faster on their AI apps "without worrying about the complexity and cost of scaling for a growing audience."

For Priya, that means enabling the new interactive capability in the Claude app, describing the trivia helper, and letting Claude write the code. When it is ready, she shares it through a link.